"Building the future of AI coding with MCP in VS Code and Claude" is a webinar available on demand on claude.com. Its listing calls it a technical deep dive and invites viewers to discover "how VS Code's full MCP implementation unlocks powerful AI coding workflows with Claude." Three speakers are featured: Theo Chu, Product Manager, MCP at Anthropic; Harald Kirschner, Principal Product Manager at Microsoft; and Burke Holland, a developer advocate at Microsoft.